In the pr-review-crew quickstart of anthropics/claude-quickstarts, the prompt `again.md` asks the agent to execute anything it skipped earlier in its pull request review. The exact instruction is to "run what you have not run yet, with inputs meant to make the changed code raise." The inputs are therefore chosen to provoke an exception in the code that the pull request changed.